**How do I see the token the ant CLI has for me?**

*New to this. I logged in to Anthropic's `ant` CLI and now want to try the Claude API from a separate HTTP client, which asks me for a token. Is there a command that shows it?*

Run this:

```bash
ant auth print-credentials --access-token
```

It prints an access token, the credential your HTTP client sends to the Claude API as `Authorization: Bearer <token>`. The token comes from the `ant` CLI's active profile, meaning the profile the CLI is currently using. To check which organization and workspace you are logged in to before you use the token, run `ant auth status`.